**`BetaMessageAccumulator` compared with `MessageAccumulator`**

`BetaMessageAccumulator` differs from `MessageAccumulator` in what it produces. Both are Anthropic Java SDK helpers that record the events of a streamed Claude API response as they are processed. `MessageAccumulator` builds a `Message`, whereas `BetaMessageAccumulator` builds a `BetaMessage`. Usage is the same for the two: create an accumulator, feed it each event, and fetch the finished object after the stream ends.